An API key left in the environment wins over an admin sign-in: while it is set, the Anthropic SDK and the `ant` CLI use the key, not the token. Interactive Claude Admin API work therefore clears it before signing in. Install the latest `ant` CLI and dedicate one administration shell to both sign-in and requests. The first command marks the active profile with an asterisk, which you record for switching back.

```bash
ant profile list
unset ANTHROPIC_API_KEY
ant auth login --profile admin --admin
export ANTHROPIC_AUTH_TOKEN=$(ant auth print-credentials \
  --profile admin --access-token)
```

Every later call in this shell carries the `org:admin` token from `ANTHROPIC_AUTH_TOKEN`, regardless of the active profile.